Before a planning meeting, a network architect named Helen is asked to draw where traffic flows for two proposed Claude integrations. One reads project folders on staff laptops, and the other exposes a service her company hosts. She isn't sure whether they follow the same path.

They take different paths. The first fits an MCP Bundle (MCPB), a `.mcpb` package that Claude Desktop installs. An MCPB runs on the user's machine, communicates via stdio, and has access to local and internal resources. The second fits a remote connector, which runs on the developer's servers, here her company's, communicates via HTTPS, and is accessed through Anthropic's infrastructure. Helen's drawing should place the MCPB server on each laptop beside Claude Desktop, and place the remote connector on company servers with Anthropic's infrastructure in between.